`LanguageModelSession` is Apple's type, and for that reason Claude for Foundation Models, a Swift package in beta, does not configure server tools on it. Server tools (web search, web fetch and code execution, all run on Anthropic's infrastructure) are set on the `ClaudeLanguageModel` instead:

```swift
let model = ClaudeLanguageModel(
  name: .sonnet5,
  auth: auth,
  serverTools: [
    .webSearch(maxUses: 5),
    .codeExecution,
  ]
)
```

Varying the set from one conversation to another means constructing multiple `ClaudeLanguageModel` instances.